**Q: I maintain an MCP server and want Claude Managed Agents to be able to run its slow calls in the background. Does my server need to support anything in particular?**

Yes, two things. MCP Tasks on Claude Managed Agents works with MCP servers that support the MCP Tasks extension and protocol version 2026-07-28. With both in place, your server can run a long call as an MCP Task, a background job of up to 24 hours whose result goes back to the agent when it finishes. On the agent's side, the developer sets `async_tools` to `{"type": "enabled"}` when creating the session. Anthropic announced the feature in beta on December 9, 2026, for eligible models.